**Q: My older notes on Claude Code mention console.anthropic.com for login, but I believe the address moved to platform.claude.com. Do I have that right?**

You do. Claude Code 2.1.7 changed the OAuth and API Console URLs from console.anthropic.com to platform.claude.com. The change covered both kinds of URL: the ones used for OAuth and the ones for the API Console. Notes that list console.anthropic.com for these purposes describe the address that Claude Code used before version 2.1.7, and platform.claude.com is the address that replaced it in that release.